**I'm brand new here: my Claude Managed Agents session exists, but the agent has no task yet. What do I do in C#?**

Send it a user message event. In the C# SDK, where Managed Agents lives under `client.Beta`, the type is `BetaManagedAgentsUserMessageEventParams`, and its `Content` is a list of blocks. Plain text goes in a `BetaManagedAgentsTextBlock`. Order is important: open the event stream first and send second, because the stream reports only what happens after it connects.

```csharp
using Anthropic.Models.Beta.Sessions.Events;

var events = client.Beta.Sessions.Events;
Task Send(BetaManagedAgentsEventParams e) => events.Send(session.ID, new() { Events = [e] });

using var stream = await events.WithRawResponse.StreamStreaming(session.ID);
await Send(new BetaManagedAgentsUserMessageEventParams
{
    Content = [new BetaManagedAgentsTextBlock { Text = "Write a script that sorts a CSV by date" }],
});
```

The agent's activity then arrives on `stream`.